**Half of support tickets handled by agents**

Half of the support tickets at one digital asset management company were being handled by AI agents at the time its CEO was interviewed, and on some tickets the agents took the work up unprompted, wrote the code, and committed it. The company is Canto, and the agents are its own, running on Claude. The figure comes from CEO Wain Kellum, who cited it to Anthropic in a "Voice of the CEO" interview as a sign that the approach was producing results.